For the settings side of audio, video, sharing and recording in Zoom's Electron Meeting SDK, the Zoom plugin for Claude lists four modules: `zoom_setting_audio`, `zoom_setting_video`, `zoom_setting_share` and `zoom_setting_recording`. They sit alongside a fifth module named simply `zoom_setting`, which comes first in the list. The plugin's module map, kept in the anthropics/knowledge-work-plugins repository on GitHub, puts all five under the heading "Settings".